**Near-API access means checking every customer**

Access that comes close to the general Claude API leaves the choice of use with your customers. When an offering works that way, each customer has to be eligible for Enterprise Frontier Safeguards (EFS) at the point you first serve them with it, and zero data retention (ZDR) on certain models carries an identical eligibility rule. Anyone who falls short can still be served under standard data retention and human review, which the Covered models support article describes. Offerings of this kind, with open-ended instructions and open-ended output, are called promptable.